By the end of 2025, every Banner Health employee had been given an AI tool for work ranging from communications and content creation to knowledge retrieval and complex document analysis. The 55,000+ people with access work in the health system's hospitals and medical offices across six states. The tool runs on Claude Sonnet 4.5, and Banner calls this enterprise AI platform BannerWise.